**Everything on the first-party Claude API is on the Anthropic managed Google Cloud version too, right? Same API and all.**

Anthropic runs both, but the feature sets differ. Claude Models on Google Cloud (Anthropic managed) doesn't support these four features, among others:

- MCP tunnels
- Linked billing (beta)
- Workload authorization grants (beta)
- Signing in with Claude (beta)

Signing in with Claude has a workaround: create your app in an organization on the first-party Claude API instead of the organization tied to your Google Cloud project. Don't confuse MCP tunnels with the MCP connector (beta), which is a separate feature and is available on Claude Models on Google Cloud (Anthropic managed).